**Interactive question tool and `structuredContent` (Claude Code 2.0.21)**

The interactive question tool was added to Claude Code, Anthropic's terminal-based coding agent, in version 2.0.21. Plan mode changed in the same release, with the changelog stating: "Claude will now ask you questions more often in plan mode". Version 2.0.21 also extended MCP handling by supporting the `structuredContent` field in tool responses.